# How to turn on Claude Code cloud sessions and Remote Control after applying the unified HIPAA configuration

On Claude Enterprise plans, the unified HIPAA configuration is the organization setting for customers that handle protected health information under a Business Associate Agreement (BAA) with Anthropic. Applying it doesn't switch on any cloud feature. An Owner can enable cloud sessions, cloud scheduled tasks, and Remote Control only after it is applied, and should enable only what the organization's policies allow. These steps cover cloud sessions and Remote Control.

1. **Let at least 1 hour pass after the configuration is applied.** During that hour, open **Organization settings > Data and privacy**. The **Unified HIPAA configuration** row displays the time at which the wait ends.

2. **If your organization has Zero Data Retention for Claude Code, watch for a different message.** The row reads **Cloud features aren't available yet** in place of an end time. Anthropic turns Zero Data Retention off automatically, usually about an hour after you apply, and cloud sessions, cloud scheduled tasks, and Remote Control remain unavailable until that happens. Continue only when the message has disappeared. If it is still showing a day after you applied, contact your Anthropic account team.

3. **Turn on Cloud sessions.** Have an Owner go to **Organization settings > Claude Code** and switch on the **Cloud sessions** toggle.

4. **Turn on Remote Control if you want it.** The **Remote Control** toggle is on the same page. It is optional, and it needs cloud sessions to be on, which is why it comes after step 3.